**Prerequisites for Claude Managed Agents sandboxes on Kubernetes**

The Kubernetes recipe for self-hosted Claude Managed Agents sandboxes asks for three things in the cluster: nodes that can run gVisor, the Agent Sandbox controller that manages the sandbox pods, and a CNI (the cluster's network plugin) that enforces NetworkPolicy. It asks for two tools on the machine that performs the install: `kubectl` 1.27 or newer and `helm` 3 or newer.